GovTribe's toolset for Claude reaches past contracts and grants. Four further tools in its Claude marketplace listing are Search_Federal_Forecasts, Search_Federal_Transactions, Search_Federal_Agencies and Search_Major_Defense_Programs. The first three carry the Search_Federal_ prefix and concern federal forecasts, transactions and agencies; the fourth concerns major defense programs. GovTribe is an integration for searching government procurement and spending data from Claude.